**Which Claude models count as "earlier" for structured outputs?**

*I keep seeing that structured outputs on the Claude API act differently on older models. We run Claude Haiku 5.5. Is that one of the older ones?*

Yes. The earlier group is Claude Mythos Preview plus every model whose version number is 5.5 or lower, so Claude Haiku 5.5 and Claude Fable 5.2 both belong to it. Structured outputs constrain Claude to a JSON schema in two forms: JSON outputs and strict tool use (`strict: true` on a tool). For the earlier group, expect differences from later models in four areas: how responses look, which schema rules apply, the complexity limits on a request, and how schemas are cached.